**Updating instructions from a hook without touching the system prompt**

A Claude Agent SDK app can tell Claude about a changed condition mid-session and still leave the recorded system prompt as it is. A hook callback, registered for `UserPromptSubmit` or `PostToolUse`, supplies a sentence phrased as a fact, for example "The workspace is now read-only". That sentence enters the conversation wherever the hook fired instead of entering the system prompt. The value the callback returns to do this is named `additionalContext`.